**Checklist: what to pass to `PushMessages()` in the C# SDK**

`PushMessages()` adds messages to the history of a C# tool runner, the beta helper that loops over Messages API calls and tool executions. Like `SetParams()`, it marks the state as modified when called in the loop, so the runner skips its automatic append of the assistant message and tool results for that turn. Java's `setNextParams()` and PHP's `setMessagesParams()` and `pushMessages()` have the same effect on the append. Before merging code that calls it, confirm each item. Here `message` is the yielded response and `toolUseBlock` is the tool call found in it.

**The assistant turn comes first.** Rebuild it as a `BetaAssistantMessageParam` from the `Json` of each content block.

```csharp
var assistantTurn = new BetaAssistantMessageParam
{
    Content = new BetaMessageContentParam(
        JsonSerializer.SerializeToElement(
            message.Content.Select(block => block.Json).ToArray()
        )
    ),
};
```

**The tool result carries the call's ID.** Construct `BetaToolResultBlockParam` with `toolUseBlock.ID` and set its `Content`. The runner does not run the tools of a turn you took over, so the content comes from your own execution.

```csharp
var toolResult = new BetaToolResultBlockParam(toolUseBlock.ID)
{
    Content = await getWeatherTool.ExecuteAsync(toolUseBlock, default),
};
```

**The result travels in a user message.** Place it in a `List<BetaContentBlockParam>` on a `BetaUserMessageParam`.

**Any follow-up comes last.** It is one more `BetaUserMessageParam` in the same call.

```csharp
runner.PushMessages(
    assistantTurn,
    new BetaUserMessageParam { Content = new List<BetaContentBlockParam> { toolResult } },
    new BetaUserMessageParam { Content = "List the temperature first." }
);
```

**The call runs only when the stop reason is `tool_use`.** The C# runner exits after any stop reason besides `tool_use`, `pause_turn` or `compaction`, even when messages were pushed.